To keep token spend in check, IT administrator Mei put `"effortLevel": "medium"` in her company's Claude Code managed settings. A week later she finds developers running at `xhigh` and suspects the policy is broken.

It is working as designed. Claude Code resolves a session's effort level, the setting that trades token spend against capability, by taking the first source that applies: the `CLAUDE_CODE_EFFORT_LEVEL` environment variable, a level picked in the session, the `--effort` launch flag, settings, and finally the model's default. A managed `effortLevel` applies at the settings step, so users can still change the level with `/effort` or `--effort`.

What Mei wants is a ceiling. To keep users at or below a level, she should set `maxEffortLevel`. That cap also limits skills and subagents that set their own `effort` in frontmatter.